**Semantic tool search**

Semantic tool search is a pattern that treats tools as discoverable resources. As the Claude Cookbook recipe "Tool search with embeddings" teaches it, the developer does not front-load hundreds of tool definitions. Claude receives a single tool named `tool_search`, and that tool returns the relevant capabilities on demand. The recipe demonstrates the pattern in Python with `claude-sonnet-5-5`, and it uses semantic embeddings to decide which tools in the library are relevant to the task.